An async generator that yields nothing stands in for the prompt when a Python Agent SDK app picks up a tool call that its `PreToolUse` callback hook deferred. The app reuses its original hooks and `can_use_tool` callback, sets `resume` to the session ID, and hands both to `query()`. Python SDK v0.2.191 or later is required (v0.3.339 or later for TypeScript).

```python
from claude_agent_sdk import ClaudeAgentOptions, query


async def no_prompt():
    return
    yield  # Makes this function an async generator


async def resume_deferred_call(session_id, hooks, can_use_tool):
    options = ClaudeAgentOptions(
        resume=session_id, hooks=hooks, can_use_tool=can_use_tool
    )
    async for message in query(prompt=no_prompt(), options=options):
        print(message)
```